Whether a Datadog v2 payload is wrapped depends on the endpoint. Searching logs or events in v2 uses a flat shape with top-level keys:

```
{"filter": ..., "page": ...}
```

Incidents, users, downtime, notebooks and spans, which the `datadog-api` skill's reference in Anthropic's claude-tag-plugins repository names as v2 collection endpoints, nest their payloads instead:

```
{"data": {"type": "...", "attributes": {...}}}
```

On lists the wrapper becomes `{"data": [...]}`. That reference calls this wrapping the JSON:API envelope.